Coming in under the target in every pass is one example of a success condition for a Claude API workload that has a latency goal: the point estimate must be below the target each time the candidates are run, interleaved with the baseline, over the same eval tasks. Whatever condition is chosen gets written down in advance. A measured latency search places it inside its first decision rule, the one fixing the wait and the percentile.